Before a service can register end customers with `POST /v1/user_profiles` on the Claude API, or manage the user profiles it has created, it needs a suitable credential. That credential must come from the organization serving those end customers and have at least the developer role. It takes the form of an access token, which can be obtained through Workload Identity Federation, for example, and no Admin API key is involved. The scope the token must carry is `workspace:developer`.